**A server tool result is the trigger for fresh edits**

Without a server tool result, a resuming request won't edit the context in any new way. It reproduces the edits that were made earlier and leaves it at that. Once a server tool has returned a result, further edits can be made. Developers who combine the Claude API's Resumable Messages beta with context management features meet this rule whenever they send back a token marked `available` on a request that uses context editing.